**Tracking AI citations, AI crawlers and AI clicks in Claude**

AI citations, AI crawlers, and AI Overviews and AI Mode clicks are among the things a brand can follow when measuring its visibility in AI search. Markifact's Claude marketplace listing assigns each a data source: the citation and crawler tracking is done with Microsoft Clarity, while the reporting on AI Overviews and AI Mode clicks comes from Search Console. By Markifact's account, both jobs are handled by its AI Search Visibility MCP, which appears in the marketplace as AI Search Visibility by Markifact.